# How to find where a plugin's secrets are stored in Claude Desktop on 3P

Plugins in Claude Desktop on third-party (3P) involve two kinds of secret: OAuth tokens from a sign-in to a plugin server, and secret plugin settings, which are values such as an API key that a plugin asks for and marks as sensitive. The location depends on the operating system and on whether the user acted in **Code**.

**1. Identify where the sign-in happened.** Tokens from a sign-in in **Code** are in Claude Code's own credential store. For a sign-in outside **Code**, continue to step 2.

**2. Look in the location for the platform.** Windows and Linux use an unencrypted `.credentials.json` file in the application-data directory, under one of these paths:

```text
plugin-mcp-auth/
connectors/*/plugin-mcp/
```

macOS uses the login keychain, and uses that file if the keychain rejects the write. On all three platforms, any program that runs under the user's OS account can read these tokens.

**3. Check secret plugin settings.** A value entered in **Code** goes to Claude Code's own credential store. That is an unencrypted file on Linux, and on Windows by default. On macOS it is the login keychain, or that file if the keychain rejects the write.

**4. Rule out a secure storage outage.** A value that a Code session seems to lack may be an environment variable saved in the app's settings. While the operating system's secure storage isn't available, Code sessions don't get those variables, apart from `CLAUDE_CONFIG_DIR` in version 20.24353.0 or later. On a Mac or on Windows, the built-in browser then also keeps cookies and other website data only in memory. Restarting the app can restore secure storage, so try that first.